**`Index()` and `SetIndex()` on the fallback state**

`Index()` and `SetIndex()` are how Go code reads and sets the index of `BetaFallbackState`, the in-memory state of Claude's client-side refusal fallback middleware (beta). To keep the state across processes, store the index and set it on a new state. The index is named `index` in Python, TypeScript, PHP, and Ruby, `Index` in C#, and `index()` in Java. It's a position in the fallback list, so a state used with a shorter list raises an error.

```go
saved := state.Index()
restored := &betafallback.BetaFallbackState{}
restored.SetIndex(saved)
```